**A "show reasoning" panel that stays blank**

An app built on the Claude API adds a panel for Claude's reasoning, and nothing appears in it even though thinking blocks arrive, each with a signature. On many models that is the default behavior, named `"omitted"`. Ask for summaries through the `display` field of `thinking`:

```json
{
  "thinking": {
    "display": "summarized"
  }
}
```

Choosing `"titles"` (beta) would not reliably fill the panel, since non-streaming requests get no titles and some blocks go without one even in a stream.